**Does an app built with Macaly Cloud remember what people enter, or is it gone on the next visit?**

It can remember. Macaly Cloud, the Claude marketplace plugin for building websites and web apps, stores and manages data in a persistent database. Customer records, form submissions, bookings and inventory are the examples its listing gives. An app built this way can also have user accounts and sign-in, and it can let people submit and update information. That data stays available across visits, so a booking entered one day is still there when the person returns.